The `document` content block of the beta Claude Messages API accepts optional fields beyond its `source`. `title` is a string of 1 to 500 characters. `context` is a string with a minimum length of 1 character. `citations` is a configuration object containing an optional `enabled` boolean. A block may omit any of the three.

```json
{
  "type": "document",
  "source": {"type": "url", "url": "https://example.com/report.pdf"},
  "title": "Annual report",
  "context": "Covers the previous year.",
  "citations": {"enabled": true}
}
```